**Smallest possible diff for a proxy-and-timeout Claude client**

This setup configures a timeout, a proxy and a transport for the `anthropic` Python SDK:

```python
from anthropic import Anthropic, DefaultHttpxClient

client = Anthropic(
    timeout=httpx.Timeout(60.0, connect=5.0),
    http_client=DefaultHttpxClient(proxy="http://proxy.example", transport=httpx.HTTPTransport(retries=1)),
)
```

None of these lines has to be rewritten for version 1.x, even though 1.x expects objects from the fork `httpx2`. What changes is the import above them. As long as the SDK is the module's sole reason for using `httpx`, replace `import httpx` with `import httpx2 as httpx`.